# Decision guide: a Clinical Trial Forecast prompt names a tool you may not have

The prompts in the prompts/ folder of the Clinical Trial Forecast skill (anthropics/life-sciences repository) refer to connectors called clinical_trials, pubmed, biorxiv, chembl and fda, and to tools called WebSearch and web_fetch. A given task may have none of them, so each sub-agent running a step maps the name onto what the person allowed at launch.

**The prompt says "clinical_trials MCP" or "clinical_trials connector".** Take the first option that applies:
1. An allowed registry connector, whose tool names may differ.
2. The registry's API v2 through web_fetch, if allowed.
3. The run's records, from its files or built from web search.

**The prompt says "pubmed MCP" or "pubmed connector".** The order is:
1. An allowed literature connector.
2. web_search or web_fetch of PubMed and journal pages, if allowed.
3. The attached documents.

**The prompt names WebSearch, web_fetch, biorxiv, chembl or fda.** Use web_search, web_fetch or that connector only if it is allowed.

**The prompt names Read, Grep or Glob.** These mean your own tools for reading a file, searching file contents and listing files by pattern. Without such tools, use bash with cat, grep and ls. Bash is not a way onto the web: the skill forbids reaching websites from code, whether with curl, python or any other command.

**The prompt names some other tool that you lack or may not use.** Skip it.

**The run has no outside access at all.** Every prompt opens with a note on the local source library, and in this case a second note says that only the project files are available. Use the files wherever the prompt says to search the web or query a connector, and write what is missing as a gap.